**Reconciling Claude Code analytics totals with headcount**

*I count 60 engineers using Claude Code, but the Claude Code Analytics API shows far fewer. What exactly is in scope for this report?*

The Claude Code Analytics API, part of the Admin API, tracks Claude Code usage on the Claude API and nothing else. A record appears only when the usage was authenticated against your Claude Console organization. That rule applies to every record, whether its `customer_type` field reads `api` or `subscription`, so a `subscription` value does not mean the row came from outside your Console organization. Engineers who sign in with a Claude subscription plan are counted under their claude.ai organization instead. If part of the company uses Claude Platform on AWS, view that Claude Code usage on the **Usage** page in the Claude Console.